Kwame is a graduate student writing a seminar paper on one blockchain project. He needs background on the project itself, the recent news about its coin, and some sense of what the wider crypto press is reporting so he can place the project in context.

The CoinGecko connector, available in the Claude marketplace, covers these three requests. Its listing says it can pull project fundamentals, meaning the basic information about a coin's project, and it lets users catch up on crypto news either globally or for a single coin. Kwame can ask Claude for the project's fundamentals, then for news limited to that one coin, and then for global crypto news to see the broader picture. The connector's tools include get-coin-info and get-crypto-news.